**Why a clean response does not prove a TRES Finance export worked**

An export request to TRES Finance can come back as HTTP `200` with `errors: null` and still produce nothing. According to the `tres-report-create` skill, this happens because report creation is a side effect of a GraphQL query against the BFF, so small mistakes go unreported: literals written inline, a variable renamed to something like `$ef`, or a required param left out. Looking the row up by name is the only reliable proof. The skill, part of the TRES Finance plugin for Claude Code, makes that lookup compulsory after each trigger and labels it Step 1c.